**The lifetime clock of a run ignores pauses**

Lifetime, for a workflow run in Claude Managed Agents (beta), is the span after which that execution of an agent-written program ends with `timeout_error`. It defaults to 24 hours, and the agent may set a different one, though no event discloses the agent's choice. The clock doesn't stop during a pause. A run halted because the session reached its budget continues to use up its lifetime and can expire before the budget is raised or removed.